`pdf/extract_fields.py` is a Python script in Anthropic's example Agent Skill for PDF forms on Claude Platform. It opens the PDF with pypdf's `PdfReader` and stores the form fields as JSON. Its entry point checks the argument count:

```python
if __name__ == "__main__":
    if len(sys.argv) != 3:
        print(f"Usage: python {sys.argv[0]} <pdf_path> <output_json_path>")
        sys.exit(1)
    write_field_info(sys.argv[1], sys.argv[2])
```

The instruction file `pdf/forms.md` tells Claude to run `python ./extract_fields.py <input.pdf> <fields.json>` from that instruction file's own directory, so the relative path refers to this script.